Suppose an agent must look up information on the web while running in the Claude Managed Agents beta on Amazon Bedrock. The capability comes in the form of an MCP tool supplied by Amazon Bedrock AgentCore Gateway. Whether a session gets to use it depends on the session's IAM role together with the authorization of the gateway itself. The tool to look for among the gateway's MCP tools is AWS's Web Search Tool.